The first week of a veterinary clinic's booking assistant goes badly. Its developer sends full-size captures of a large reception monitor back to Claude Opus 5.5 and expects the server to shrink them, but each of those requests fails validation.

The assistant uses the computer use tool on the Claude API, declared as `computer_toolset_20260801`. With this toolset, every image the application returns must already be within the model's image size limits. That covers regular screenshots and also the images produced for `zoom`, the member tool that shows a region in detail. The toolset has no setting for display dimensions, and the API performs no downscaling, so an oversized image in a `tool_result` block is rejected with a validation error.

The developer's fix is to check each capture and each zoom image against the limits and resize it in application code before placing it in the `tool_result`.